A change to a Model Context Protocol (MCP) transport is implemented in the official MCP SDKs. That raises questions of whether the change is feasible, what reference implementations exist, and in what sequence it rolls out. These three topics are handled through coordination between two working groups, the SDK WG and the MCP Transports Working Group.